The Superhuman Mail plugin for Claude lists 24 tools on its marketplace page. Seven of them concern drafts and sending:

```
create_or_update_draft
get_draft
list_drafts
discard_draft
send_draft
get_draft_send_status
undo_send
```

Drafting replies and sending email are both among the tasks that the listing says users can do from Claude with this email and calendar assistant for Gmail and Outlook.